**Worked example: a stalled CA replacement on two Docker Compose hosts (Claude Enterprise MCP tunnel)**

A team runs the stack for an MCP tunnel on one Docker Compose host and later added a second. An added host uses its first host's certificate authority (CA). A replacement of that CA was started and never finished, and now the compromise response has sent the team to check the tunnel's certificates and tokens.

The engineer prints the fingerprint and gets the new CA. That isn't the full list, since a proxy can use an old CA that the command doesn't print. The replacement is unfinished, and the running proxy on the added host might still serve the old server certificate, so the old fingerprint has to be added from the team's records. The same rule would apply if the replacement had failed or a CA had been lost.

Nobody saved that fingerprint. An unrecorded CA accounts for one certificate on the tunnel's page only when three things are true:

1. A case for an extra CA applies. Here it is the unfinished replacement.
2. A running proxy might still serve that CA. The added host's proxy might.
3. No record of the fingerprint exists.

All three hold. The Owner revokes no certificate on the tunnel, contacts the Anthropic account team, and still checks the tokens.

**Certificates** shows two entries: the new CA, and one that the unrecorded CA accounts for. Among the tokens is one that no cluster or host uses and no Owner recognizes, which makes it unknown. The hold on revocation covers only certificates, so the Owner revokes the token, and the team follows the response to a compromised MCP tunnel. A third, unknown certificate would have stayed unrevoked, and it too would have led to that response.